Lists of model names go stale, and a developer who writes review tooling wonders how a checker can know which Claude models are allowed on the day it runs. The `model-check` command of the anthropics/claude-cookbooks repository handles this with its opening step. Before any model reference is examined, Claude is told to fetch the current list of allowed models from this address:

```
https://platform.claude.com/docs/en/about-claude/models/overview.md
```

Only after that fetch do the four checks begin, covering current models, older models, non-public names and aliases. The command file, `.claude/commands/model-check.md`, also carries its own short list of current models, but it instructs Claude to trust the fetched overview page whenever the two differ. The order of steps puts the published page in hand first.